**If I give Claude Mythos 5.1 screenshots of a dashboard, can it send back a redrawn image? And since the window is a million tokens, can the answer be that long too?**

The screenshots are fine as input, but no image comes back. Claude Mythos 5.1 accepts text and images and produces text only, so its response about your dashboard will be written.

The two size limits are separate numbers. The context window is 1M tokens, while the maximum output is 128K tokens, which is the limit on the synchronous Messages API. A single reply therefore tops out at 128K tokens, far below the window size. Using the model requires your organization to be verified through one of Anthropic's verification programs.